Sending OpenTelemetry traces to an observability platform is handled by the telemetry destinations API. Usage data comes from the legacy `/v1/organizations/usage_report/messages` or the beta `/v1/organizations/analytics/usage`, with costs at the beta `/v1/organizations/analytics/cost`. Limits are read with `GET /v1/organizations/rate_limits` and `GET /v1/organizations/workspaces/{workspace_id}/rate_limits`. `/v1/organizations/workspaces` accepts create, get, list, update, and archive, while `/v1/organizations/external_keys` accepts create, get, list, update, and delete for customer-managed encryption keys (CMEK). An organization can call all of these Admin API endpoints on Claude Models on Google Cloud (Anthropic managed).